A Go developer's fleet-maintenance assistant moves from Claude Fable 5.2 to Claude Fable 5.1 and back. Fearing errors and wasted spend, she wrote a filter that strips the newer model's reasoning out of the history before each switch.

The filter can go. The right approach is to send the full conversation every time. The Claude API itself drops whichever thinking blocks the current model can't read, charges nothing for them, and completes the request.

To see what was removed, she adds the beta header `thinking-binding-controls-2026-08-01`. The response then lists every dropped block, under a field whose spelling varies by SDK language:

| Where | Field |
| --- | --- |
| API response | `input_transformations` |
| Java, PHP | `inputTransformations` |
| C#, Go | `InputTransformations` |

In her Go code, she reads `InputTransformations` to log the drops.